**Q: Which personal details does the hiring screener ignore?**

In Anthropic's small-business plugin, the hiring-screener skill tells Claude not to score, rank or comment on several personal signals, and not to let them influence the ordering. Each comes with a stated reason:

- **Name:** a proxy for ethnicity, gender and national origin.
- **Age, graduation years and "digital native" reads:** direct age discrimination.
- **Gender, pronouns and photo:** protected, and irrelevant to the work.
- **Address, neighborhood and guesses about the commute:** a proxy for race and class. The skill leaves it to candidates to judge their own commute.

These four are part of a longer off-limits list that also covers signals such as school prestige and employment gaps.